The `returns` skill in the support desk example of anthropics/single-agent-loop-kit, an Anthropic GitHub repository, lists the sample return policy of the made-up company Tamberwick Home so that the agent can explain an outcome. The `start_return` tool does the actual checking. The three rules are:

- Items can be returned within 30 days of delivery.
- Final sale items cannot be returned.
- An order that has not been delivered cannot be returned yet.

The skill allows no exceptions. If a customer asks for one, the agent is to say plainly that it can't and which rule applies.